**Code review: the URL in an MCP URL mode elicitation request**

The change under review adds third-party OAuth to a production Model Context Protocol (MCP) server built to the 2026-07-28 specification. The server uses URL mode elicitation, which asks the client to open a web address for the user. The proposed value for the `url` field is the following, where the query parameter names are the author's own:

```text
http://mcp.example.com/connect?email=joe@example.com&login_token=abc123
```

**Comment 1, blocking.** The email address has to come out. A server MUST NOT include sensitive information about the end user in the URL that it sends to the client, and that covers credentials as well as personally identifiable information.

**Comment 2, blocking.** Here `login_token` grants access to the user's protected resources to anyone who holds the link. A URL that is pre-authenticated to reach a protected resource is prohibited (MUST NOT), since a malicious client could use it to impersonate the user.

**Comment 3.** The scheme is `http`. Servers SHOULD use HTTPS URLs outside development environments, and this deployment is production.

**Suggested direction.** The specification's non-normative example uses this form:

```text
https://mcp.example.com/connect?...
```

In that example the link leads to a connect route hosted by the MCP server, and identity is established when the browser arrives. The route checks that the visitor is logged into the MCP server or the MCP authorization server. It also checks that the session user is the same person for whom the elicitation was issued. The redirect to the third-party authorization endpoint happens after both checks. With that design, the server learns who the visitor is from the browser session, so the link has no need to carry a credential.